**The cloudflared `--url` flag in an MCP tunnel stack**

`--url http://localhost:8080` gives cloudflared its forwarding target, the MCP tunnel proxy, in the Docker Compose deployment of MCP tunnels on Claude Platform (research preview). The flag is required in the manual flow, the install without programmatic access, because no ingress rules are pushed there. If it is omitted, cloudflared has no route for incoming requests and returns a 503 for each one. The service also takes `TUNNEL_TOKEN` from the environment:

```yaml
command: tunnel --no-autoupdate run --url http://localhost:8080
environment:
  - TUNNEL_TOKEN
```